The permissions and access of the connected Filevine user are respected when Claude acts in Filevine, according to the plugin's Claude marketplace listing. Within those bounds, Claude can carry out supported Filevine API operations, because the Filevine API is the interface underneath the integration. That integration is the Filevine API Connector.